A chess coaching app discusses a game move by move. Its developer hesitates to store the conversation for reuse on every turn, fearing that by move forty the app will pay the storage surcharge on the entire game each time a player speaks.

Prompt caching on the Claude API does not bill that way when the loop is steady. A cache write is billed only for the delta past the highest cache hit, the furthest point in the prompt that was already found in cache. Each request should therefore read everything accumulated so far and write only what the last turn added, so the write premium of about 1.25× applies to a small slice.

The developer can put a `cache_control` breakpoint on the last content block of the newest turn, then confirm in `usage` that `cache_read_input_tokens` grows while `cache_creation_input_tokens` stays small.